Better answers at lower cost are the reason to keep a Claude Code context focused, and the way to do it is to run `/clear` when moving from one task to the next. Fear of running out of room is no longer a reason. At around 400K tokens on most current models, Claude Code compacts the conversation on its own, so aggressive context management can be dropped. That automatic step is called compaction.